`limits.memory` is the Kubernetes value that sets memory for a self-hosted Claude Managed Agents server. It sits under `server.resources` in the server values file. When dynamic workflow runs often approach 128 concurrent workflow agents, the recommendation is 8 GiB for each server, and 1 GiB more if you use the Files API. Dynamic workflows, currently in beta, let an agent split a large task across many agents through a script that the server runs in the background. With the default `scheduler.max_concurrent_turns`, 128 is the most workflow agents that one server runs at once.